Late in the evening, a shopper wants to sort out a confusing order problem. She would rather not wait in a queue, she is unsure how to describe the issue, and she wants a person available if the automated route fails.

A business running Amazon Q in Connect, the Claude-powered customer service assistant of Amazon Connect, can offer her four things listed in Anthropic's case study. She gets instant, conversational self-service options across multiple channels. Natural language understanding helps disambiguate complex customer issues, meaning it works out what an unclear request is really about. Responses and recommendations are personalized based on her history and context. And when a human is needed, there is a seamless handoff to an agent. These are the capabilities that the product provides for end-customers, the people who contact the business for support.